**Claude Code and the MCP Events extension**

Claude Code supports the Model Context Protocol (MCP) Events extension (`io.modelcontextprotocol/events`) in the poll and push delivery modes, according to the community-maintained Extension Support Matrix. Events lets a client subscribe to upstream events and defines three modes: poll, push and webhook. Because the Claude Code entry names just two, webhook delivery is not supported. Most Events implementations in the matrix predate SEP-3415 reaching Final and track the draft specification.